**Q: I want my Claude Code session to carry on between my prompts. What are the options, and how do I pick?**

There are three, and the deciding question is what should start the next turn.

* **`/goal`** starts it when the previous turn finishes, or, in an interactive session, when an idle check-in or automatic retry comes due. It stops when a model finds your condition met or impossible, when a turn fails on an error you must fix, or when you run `/goal clear`.
* **`/loop`** starts it after a time interval elapses, and continues until you stop it or the loop ends on its own.
* **A Stop hook** starts it when the previous turn finishes, and your own script or prompt decides when to stop.